**Worked example: moving a coding agent to Claude Fable 5.2**

Consider a team whose coding agent ran on Claude Fable 5.1 and now needs to run on Claude Fable 5.2 through the Claude API.

The team begins with `effort`, the setting that determines how much the model thinks and how many tokens it spends. It writes `high` into its requests explicitly, runs its evals, and then repeats them at `medium` and `xhigh`. A fresh sweep matters because the amount of thinking at a given level can differ between Claude models.

Next comes reading. The team opens each inherited piece of text: the system prompt, skills, agent files, memory files, notes, and harness text. In the system prompt it finds "answer directly without deliberating." Claude Fable 5.1 usually followed that line, but it doesn't stop Claude Fable 5.2 from thinking at `medium` and above, so the team removes it. An agent file holds a standing instruction to delegate, which the team marks for testing.

With the text reviewed, the team runs its longest agentic tasks. It looks for five behaviors: early stops, unneeded approval requests, silent stretches, more delegation than the task requires, and additions to code that was supposed to be restructured.

Suppose the runs show two of these, excess delegation and long silences. The team addresses delegation first by removing the marked line, then measures the result and the token cost on its own tasks. Only after that measurement does it make a change aimed at the silences, which it measures the same way.